**What terms cover "sign in with Claude," and what does the beta label mean?**

*Our procurement person saw a beta tag on signing in with Claude and asked which agreement applies. I assumed beta features sit outside our contract.*

They don't in this case. Signing in with Claude is a Beta Service, which is prerelease software, and Anthropic provides it under your agreement with Anthropic, such as the Commercial Terms of Service, together with the Service Specific Terms. For your engineers, the label carries two warnings. Endpoints, parameters and behavior can change while the beta runs, and the service might not be suitable for production use. Give procurement both documents to read: https://www.anthropic.com/legal/commercial-terms and https://www.anthropic.com/legal/service-specific-terms.